`https://api.anthropic.com/v1/models/` followed by a model ID forms the raw HTTP address for that model's metadata in the Claude Models API. The call carries two headers: `x-api-key`, which holds the API key, and `anthropic-version`, set to `2026-10-21`. This curl command looks up Claude Opus 4.8 and takes the key from the `ANTHROPIC_API_KEY` environment variable:

```bash
curl https://api.anthropic.com/v1/models/claude-opus-4-8 \
  -H "x-api-key: $ANTHROPIC_API_KEY" \
  -H "anthropic-version: 2026-10-21"
```